During a spot check, a second-shift supervisor finds one shaft with a bad finish and would like to tag that single piece and ship the rest. How many parts should the report count? The NCR contract of Anthropic's claude-for-manufacturing plugin makes "how many parts" one of four questions that a nonconformance report (NCR) must answer, and says the number is rarely just the one somebody found. Its rule carries a condition: if the cause could have affected the whole run, the whole run is suspect until proven otherwise. The supervisor therefore has to ask whether whatever spoiled this shaft could have touched the others. If it could, the run belongs in `qty_suspect`, the field for scope, while `qty_found` keeps the count of what was actually found.